**Listing a Salesforce org's object types and a user's recent records**

When exploring an unfamiliar Salesforce org over REST, one request returns every sObject (object type) with its name, label and flags. That request, known as the global describe, is `GET /sobjects`. To see what the authenticated user has been looking at lately, the API offers a list of recently viewed records, controlled by a parameter named `limit` and served at `GET /recent`. The reference file `salesforce/skills/salesforce-api/references/api.md` in Anthropic's claude-tag-plugins repository covers the two endpoints, which are relative to the versioned base path.

```
GET /sobjects
GET /recent?limit=5
```